**If enterprise search is already switched on for Claude Enterprise organizations, why would a team still be unable to use it?**

Being enabled and being ready to use are separate steps. As of October 16, 2025, Anthropic said that enterprise search, which lets Claude search across a company's connected tools, was enabled for all Team and Enterprise organizations. Before teams can use it, though, admins have to customize the shared project through which it is delivered and curate the data sources for their organization. A team whose admin has not finished those two tasks cannot use enterprise search yet.